**A 300-page rulebook for a one-line answer**

Players ask a board game companion app things like "can I trade during an opponent's turn?", and every Claude API request carries the full rulebook plus all expansions. A typical question touches one paragraph.

The fix is on-demand retrieval: put the rulebook behind a tool or skill, so Claude fetches only the sections a question needs instead of receiving everything as input tokens.

Two situations argue for leaving it inline. If most calls consult most of the document anyway, keep it in the cached prefix (the repeated start of the prompt, served by prompt caching), where it is cheap. And if the app's eval shows misses on cases that hinge on a rule Claude now has to go looking for, skip the change. Fetching can also add discovery turns, so compare cost per completed task before and after.